# Seeing model requests and API-run tools within one Messages request

One Messages API request can include several model requests with API-run tools between them, and OpenTelemetry tracing for the Claude API shows each step as a span. If the API runs web search between two model requests, the steps appear in this order:

```text
anthropic.model_request
anthropic.tool_use web_search
anthropic.model_request
```

Every server tool or MCP connector tool use that the API runs gets its own tool span. The parent of all these spans is the API's `anthropic.messages.create` server span.